Before a journal entry is approved, someone should confirm that its amounts add up and have calculations behind them, that its account codes are real and fit the transaction, that it is not being posted to a closed or otherwise incorrect period, and that its debits match its credits. These four checks open the reviewer's checklist in the `journal-entry-prep` skill, which ships in the finance plugin of Anthropic's knowledge-work-plugins repository.